**How to review a bid/no-bid recommendation from customer-inquiry-intake**

The customer-inquiry-intake skill opens Chain 1, RFQ to quote, in the Claude for Manufacturing plugin. As step 1 it passes its work to `data-consolidate` and then to `quote-build`, and it is measured on quote turnaround. Its recommendation on whether to bid a customer's request for quotation (RFQ) is one the estimator confirms. These checks follow from what the skill tells Claude to disclose.

1. **Look for a statement about the capability profile.** If the profile was not available, the recommendation should describe itself as constraint-free. Manufacturability cannot have been checked without it.

2. **See whether actual cost was used.** Without closed-work-order cost from the ERP, there is no actual-cost comparable, and the recommendation should say that it was scored on capability and dates alone.

3. **Check how precedent is described.** When prior quote history is unavailable, the output should state that there is no precedent to compare against. It should not conclude from the absence that the part is new.

4. **Compare it with the previous reading.** If customer answers have arrived and reversed the call, the re-scored recommendation should say plainly that it changed and give the reason. In the skill's view, a silent reversal between readings is worse than either version of the recommendation.

The first three checks share one rationale. A recommendation that leaves out what it could not check looks identical to one that checked everything, and the plugin's shared file `absent-is-not-zero.md` exists to prevent exactly that failure.